Anthropic's commitment to principles was the reason Cursor co-founder Michael Truell gave when asked why, models aside, Cursor decided to build on Anthropic. He said that commitment is well known on the safety side but also extends to how Anthropic serves customers. In his words, "From the start, there's been a commitment to really being a platform that folks can build lasting businesses on top of, and that comes from being principled."